**Q: In the product-legal launch review, who decides whether an issue is a "Blocker" or only "Needs work"? Are the thresholds fixed?**

They are not fixed. The Eight-Category Launch Review Framework in Anthropic's Product Counsel plugin (`product-legal`, in anthropics/claude-for-legal) describes its categories as "stable framing concepts," but the line between "Needs work" and "Blocker" inside a category moves. It depends on the applicable jurisdictions, the sector regimes, and the company's own calibration, which is stored here:

```
~/.claude/plugins/config/claude-for-legal/product-legal/CLAUDE.md
```

The framework also directs Claude to research the regulatory regimes that apply to the product's sector, audience and jurisdictions before concluding that a specific fact pattern is or isn't a problem.